Installing Anthropic's On-Call Kit (anthropics/oncall-kit) starts with a stack check. Before asking anyone for anything, the installer verifies that a read-only connection exists for each capability to be bound: metrics (such as Grafana or Datadog), logs, code host, pager and alert channels. A missing connection is acceptable. The kit works around each gap, and the Gaps section of the generated `STACK.md` file records exactly what the team loses.